**Q: I ran Test permissions on Claude's Microsoft 365 connector and some tools came back as missing permissions. Do I have to fix all of them?**

No, you choose which ones matter. On Team and Enterprise plans, when the check finds tools without the Microsoft permissions they need, **Fix tool permissions** opens. If it doesn't appear, select **Review errors**. Keep the tools your organization wants, and set the others to **Blocked**, which stops Claude from using them through this connector for any member. Then select **Continue** to move on to getting the permissions approved. If you decided to block every one of those tools, select **Done** instead.